Auditing a spare-parts catalogue takes Claude Opus 5.6 a long chain of tool turns. The script gives up partway whenever a few scattered connection drops add up, although each one was followed by many good turns.

The limit should apply to failures in a row, not to the total. In a streaming beta tool runner from the TypeScript SDK, a turn is complete once `finalMessage()` resolves, and that is the point to zero the counter:

```typescript
for (let attempt = 0; ; attempt++) {
  try {
    for await (const messageStream of runner) {
      const message = await messageStream.finalMessage();
      attempt = 0; // turn completed
      // stop_reason checks on message
    }
    break; // runner finished cleanly
  } catch (err) {
    if (err instanceof Anthropic.APIError || attempt >= 2) throw err;
    runner = client.beta.messages.toolRunner({ ...runner.params });
  }
}
```

The `break` after the runner loop matters, since the retry loop has no other exit on success. Errors the app throws for truncated tool input should be rethrown in that condition too.